Two scripts in a dairy cooperative's repository make Google Cloud keys, and they differ by one line. The developer of a Claude-based herd-report summarizer has to decide which to copy for the key that Claude will use.

The line in question is `--protection-level=hsm`. For customer-managed encryption keys (CMEK), Anthropic strongly recommends HSM protection on the Google Cloud KMS key, so the script that includes the flag is the one to follow:

```bash
gcloud kms keys create <your-key-name> \
  --project=<your-project-id> \
  --location=<region> \
  --keyring=<your-keyring-name> \
  --purpose=encryption \
  --protection-level=hsm \
  --labels=anthropic-org-<ORGANIZATION_UUID>=true
```

Leaving the flag out still creates a key, but one with software protection. Anyone working in the Google Cloud console gets the recommended setting by choosing HSM under **Protection level** on the **Create key** form. `<ORGANIZATION_UUID>` is the Anthropic organization ID in lowercase.